Listing a user's contacts and searching company contacts in Zoom Team Chat use granular OAuth scopes that differ only in their prefix. According to the Zoom plugin in `anthropics/knowledge-work-plugins`, the user's list takes `team_chat:read:list_contacts`, and fetching a user's contact details takes `team_chat:read:contact`. The company search drops the `team_chat` prefix and is the only one of the three with an admin form: it takes `contact:read:list_contacts` or `contact:read:list_contacts:admin`.